A revenue operations manager wants one tidy table for a planning meeting, holding both the accounts his team already tracks and companies it has never contacted. He asks Claude to combine them.

The Prospector usage guide in the Common Room plugin, part of anthropics/knowledge-work-plugins on GitHub, advises against a combined list. It lists conflating object types as a common pitfall and states: "Never mix ProspectorCompany and Organization results in the same list." `ProspectorCompany` records are net-new companies from Common Room's external data graph, and `Organization` records are accounts already in the Common Room workspace. The two types have different fields and filter sets. An `Organization` record includes signals, scores and CRM data, while a `ProspectorCompany` record offers only company name, domain, size, industry, capital raised, revenue and location. Following the guide keeps the two kinds of results in separate lists.